**Claude appears to be down for us and it's blocking critical work. Is there an urgent lane?**

For some customers there is. Organization owners and admins on qualifying Claude Enterprise plans have prioritized options inside the support messenger for a business-critical outage. You reach the messenger by logging in, clicking your initials or name in the lower left corner, and selecting "Get help." The prioritized options are tied to both the role (owner or admin) and a qualifying Enterprise plan.

Platform status is always available on Anthropic's status page, so you can check it there as well. Anthropic doesn't offer phone support.